A cautious head of operations is asked to approve an AI helper for the incident channel. He pictures it waking engineers at night or changing production on its own, and he wants to know what happens in the first weeks.

Anthropic's On-Call Kit anticipates the worry in the template message that teams send to their Claude org Owner, found in TAG-SETUP.md. The message states, "Nothing will act autonomously", and describes the kit as propose-only with everything read-only.

It also says paging stays off until after a two-week shadow period. During that period Claude only posts drafts to a review channel, while humans run on-call as usual. The team and the Owner review the shadow period together, so he would see those two weeks of drafts before paging could be turned on.